**Our executor model is fixed and we want to review the advisor's plans. Surely there's always some readable advisor we can pick?**

Not always. Reading advice from the advisor tool (beta, Messages API) takes an advisor model that meets two conditions together. It has to return plaintext, which is true of Claude Opus 4.8, Claude Opus 4.7, Claude Opus 4.6, Claude Sonnet 5 and Claude Sonnet 4.6. It also has to be accepted by your executor, the model that runs the task and calls the advisor, because the two must form a valid pair.

Some executors accept nothing but advisors whose advice is encrypted. If yours is one of them, successful calls return `advisor_redacted_result` blocks, which the executor can use and your application can't read. Check the valid pairings for your executor before building a review feature.